**Q: Are MCP mocks in plugin evals stuck returning one fixed string? I need different data per request, plus a failure case.**

They're more flexible than that. The body of a mock file for Claude Code's `claude plugin eval` accepts two substitutions. `{{input.<field>}}` inserts a field from the tool call's input. `{{file:fixtures/{input.<field>}.json}}` inserts the contents of a fixture file stored beside the mock, chosen by an input field. For a tool whose input has an `id` field, this body returns the matching fixture:

```markdown
{{file:fixtures/{input.id}.json}}
```

To simulate a failure, set `error: true` in the frontmatter, and the body comes back to Claude as a tool error:

```markdown
---
error: true
---

No issue found: {{input.id}}
```